**With Anthropic's new computer toolset, if several actions are called in one turn and one fails, the rest stop, right?**

Right. Under `computer_toolset_20260801`, the most recent shape of Anthropic's computer use tool, each computer action (such as `left_click` or `screenshot`) is a member tool. The README of the Anthropic Computer Use Demo in anthropics/claude-quickstarts says that member calls in a turn run sequentially and stop on the first failure.

There is also a rule for replies. Each member call's block carries `toolset_name: "computer"`, and every `tool_result` that answers a member call carries the same `toolset_name`.